**What to do when a skill hits an edge case**

Failures and edge cases that turn up while a Claude skill is in use serve as material for its next revision. An author can name the problem in a prompt such as "Use the issues & solution identified in this chat to improve how the skill handles [specific edge case]". The place to take such examples, Anthropic recommends in its Complete Guide to Building Skills for Claude, is skill-creator, the skill that helps build and iterate on other skills.